**`created_by` on an `OrganizationInvite`**

The `created_by` field of the Claude API's `OrganizationInvite` object says who sent the invite, and it is null if the sender isn't recorded. Its `type` identifies the kind of sender. `user_actor` comes with `user_id`, `service_account_actor` with `service_account_id`, `admin_api_key_actor` with `admin_api_key_id`, and `api_actor` with `api_key_id`. `anthropic_actor` stands for Anthropic staff, and its `email_address` is always null because staff aren't named.

```json
{
  "created_by": {
    "type": "user_actor",
    "user_id": "user_01WxYzAbCdEfGhJkMnPqRsTu"
  }
}
```